Claude Sonnet 5.6 departs from Claude Sonnet 4.6 in two thinking-related behaviors. First, the effort parameter, which steers how much the model thinks, defaults to `medium` on the Claude API for Sonnet 5.6 and to `high` for Sonnet 4.6. Second, Sonnet 5.6 lists its thinking as "Adaptive (always on)", while the entry for Sonnet 4.6 reads "Adaptive (extended deprecated)" with no always-on designation.